**Q: How do I test whether my round-to-round eval gains on a Claude app are real or just randomness? I'm no statistician.**

A: Use runs of identical code as your yardstick. Look at how many cases flip between pass and fail across those runs, then set that against the score change from one round to the next. In an eval hill-climb (`/claude-api hillclimb`), flips as large as the round-over-round delta mean the movement is variance and you've reached the noise floor on that lever. More edits of the same kind can't move those failures. The next step is to report the best variant so far and choose between two options: raise the number of reps (repeated runs of the cases) or change the target you're optimizing.